# Design note: versioning a multi-package server for the MCP Registry

**Context.** Our Model Context Protocol (MCP) server ships as an npm package and as a nuget package, and the two are at different versions. We publish it to the MCP Registry, which is in preview. This note records what goes into the `version` fields of `server.json`.

**Decision 1: semantic versioning.** The registry would take any version format that does not resemble a range, but semantic versioning (semver.org) is its recommended practice, so we use it.

**Decision 2: the top-level version names the release as a whole.** With multiple underlying packages, the server version indicates the overall release. Each entry under `packages` keeps the version of that package, so the numbers need not all agree:

```json
{
  "version": "1.3.0",
  "packages": [
    {
      "registryType": "npm",
      "identifier": "@my-username/my-server",
      "version": "1.3.0",
      "transport": {
        "type": "stdio"
      }
    },
    {
      "registryType": "nuget",
      "identifier": "MyUsername.MyServer",
      "version": "1.0.0",
      "transport": {
        "type": "stdio"
      }
    }
  ]
}
```

In this release the server and the npm package are both `1.3.0`, while the nuget package is `1.0.0`.

**Decision 3: prereleases when only registry metadata will change.** If we anticipate publishing more than once with the packages untouched, the top-level value takes a prerelease suffix, in the pattern of server version `1.2.3-1` over a package that remains `1.2.3`.

**Known limit.** A prerelease sorts earlier than its regular counterpart. Once `1.3.0` is published, a subsequent `1.3.0-1` will not be marked "latest", so we choose between the regular and prerelease form before a release's first publication.